**Writing a test fixture for an unfinished Claude Academy course before I have API access. What should the JSON be?**

An in-progress enrollment from the Admin API has this shape:

```json
{
  "type": "academy_enrollment",
  "id": "acen_01JABCDEFGHXYZ",
  "actor": {
    "type": "user_actor",
    "user_id": "user_01J3K4L5M6N7P8",
    "email_address": "sam@example.com"
  },
  "course_id": "acco_tk9do23ky8ac",
  "course_title": "Claude Code 101",
  "status": {
    "type": "in_progress"
  },
  "created_at": "2026-10-03T16:20:00Z",
  "updated_at": "2026-10-04T09:12:30.500000Z",
  "badge_issued_at": null
}
```

Keep three details in your fixture. `status` is an object with a `type`, and it has no `completed_at` here because only a `completed` status carries that field. Times are in UTC, and `updated_at` in this example has fractional seconds while `created_at` doesn't, so test your parser on both. `badge_issued_at` is `null` because the member doesn't have the course's badge.